**Q: The markup looks good to me. Can I just tell Claude "apply this for me" and have it update the real policy document?**

That request is out of scope for the policy-redraft skill in the regulatory-legal plugin of Anthropic's anthropics/claude-for-legal repository. The skill produces proposals only. When a user asks Claude to apply the redraft to the original policy, the skill supplies this answer: "I don't apply policy changes — that's the policy owner's action after review and approval. I produce the proposal. When it's been reviewed and approved, tell me and I'll update the gap tracker." Applying the change is left to the policy owner, and the tracker update follows once you report the approval.